**The `hillclimb` status line that kept `low` effort**

`hillclimb`, the Claude API skill's configuration search, reported its verdict on `low` effort for Claude Opus 5 in a status line during Anthropic's first tau2-bench retail search. Part of it reads:

```
two runs held-out 42 and 46, mean 44.0 >= floor 43; cost mean $0.1187 <= gate $0.1208; mechanism confirmed (output tokens -34% with calls flat)
```

"Held-out" refers to 57 tasks that the search never read. Accuracy, cost and mechanism all passed. A later three-run confirm scored 77.8%, against 76.0% at default effort.